After a Claude Managed Agents session (beta) runs in a self-hosted environment, its finished files are still at the paths the agent chose, usually somewhere beneath the worker's working directory. No upload happens, since the worker leaves them in place. Developers moving from Anthropic's cloud sandboxes may expect a dedicated output folder, because there the system prompt tells the agent to copy final deliverables to one. Self-hosted sessions get neither that instruction nor the folder, which on cloud sandboxes is `/mnt/session/outputs`.